The telemetry receiver that Diego maintains for an architecture studio demands a login. To save a step, he embedded the user name and password in the address that he gave the Claude add-in for Outlook. Traces stopped entirely.

Claude for M365, the Claude add-ins for Excel, PowerPoint, Word, and Outlook, refuses any `otlp_endpoint` address that contains a user name or password. That setting holds only the base URL of the custom OpenTelemetry collector. Credentials belong in `otlp_headers`, an optional setting for authentication headers in `key1=value1,key2=value2` format. The rule holds for Claude Enterprise organizations and direct-provider deployments.

Diego's studio is a direct-provider deployment that supplies configuration through a bootstrap endpoint, so the JSON body it returns should separate the two values:

```json
{
  "otlp_endpoint": "https://otel-collector.example.com",
  "otlp_headers": "Authorization=Bearer <token>"
}
```